A developer building a collaborative document server wants one number: from the moment someone saves an edit, how long until every watcher hears about it? His home-made script logs timestamps from a dozen terminals, and he can never tell which notification belongs to which edit.

A triggered fan-out run in the MCP Inspector CLI does that matching. Pair `--load-subscribe` with a tool or a scenario, and the Inspector expects each successful call to update the subscribed resource once. The triggering calls run one at a time, so `--load-concurrency` must be `1`. That ordering is what lets each notification be tied to its call. Delivery latency is counted from the start of that call.

```bash
mcp-inspector --cli https://example.com/mcp --method tools/call \
  --tool-name update_doc --tool-arg id=1 --load --load-requests 100 \
  --load-subscribe docs://1 --load-subscribers 50
```

Here 50 sessions subscribe to `docs://1` over HTTP, and each of the 100 `update_doc` calls should notify all of them.